Priyanka's podcast-research tool summarizes interview transcripts, and a brittle regular expression tries to match each summary sentence to what the guest said. She drafts a design note for a replacement. The team's template has a row labeled "data retention status" for any API feature being adopted.

The replacement is citations, the Claude API feature that returns the exact passages supporting each claim. Priyanka sends each transcript to the Messages API as a `document` block whose `citations` field has `enabled` set to true, and reads `cited_text` from the response in place of her pattern matching.

For the template row, citations are eligible for zero data retention (ZDR), and the applicable endpoint is `/v1/messages`. The eligibility carries a caveat: restrictions apply to the models designated Covered Models. Citations being available on every model doesn't remove those restrictions, so she writes "ZDR: eligible on `/v1/messages`; restrictions apply to Covered Models."